Six growth ideas for a dental supply distributor sit on a deal analyst's desk, each described in a different way, and he cannot compare them. Anthropic's value-creation-plan skill, found in the private-equity plugin of the anthropics/financial-services repository, fixes a common format. For each revenue growth lever, meaning each route to higher revenue such as cross-selling or entering a new market, the skill tells Claude to record five things:

1. the current state and the target state
2. the revenue impact in dollars
3. the timeline to impact
4. the investment required
5. a confidence level of high, medium or low

Applied to a proposal to open a new sales region, the entry would show today's coverage and the intended coverage, the expected dollars, when they arrive, what must be spent, and one of the three confidence ratings. Every other idea gets the same five fields.